**Checking an MCP tunnel's age, status and name in Terraform**

To tell whether an Anthropic MCP tunnel has been archived, check `archived_at`: null means it is not archived, and otherwise it holds an RFC 3339 datetime string. Creation time, in that same format, is in `created_at`. A human-readable name, 1-255 characters long or null when none was set, is in `display_name`. All three are read-only attributes of `anthropic_beta_tunnel`, a data source in the Anthropic Terraform provider.

```hcl
data "anthropic_beta_tunnel" "private" {
  tunnel_id = "tnl_..."
}

output "archived" {
  value = data.anthropic_beta_tunnel.private.archived_at
}
```